After each design review, Chen spends an afternoon copying measurements out of Figma, exporting icons and splitting the work into tickets. He coordinates design operations at a payroll software company and asks whether Claude can take on those steps.

The `design-handoff` skill in the design plugin of Anthropic's anthropics/knowledge-work-plugins repository describes extra steps that depend on connectors, the links between Claude and a team's tools. Each step applies only if the matching tool is connected.

With a design tool connected, the skill tells Claude to pull exact measurements, tokens and component specs from Figma, export assets and generate a complete spec sheet.

With a project tracker connected, it tells Claude to link the handoff to the implementation ticket and create sub-tasks for each section of the spec. Chen would need both connections to cover his whole afternoon.